Sharing voice recordings with Anthropic, which covers both voice mode conversations and dictated prompts in Claude, is available on four plans: Free, Pro, Max, and Ultra. Team and Enterprise plans don't have it. Organizations with zero data retention (ZDR) don't have it either. On the eligible plans, sharing is currently limited to Claude for iOS and Android, and it stays off unless the user opts in.